**Building my first agent on the Claude API: long instructions up front, and the history gets longer each step. How do people usually set up prompt caching for that shape?**

Use two mechanisms together. Put an explicit `cache_control` marker on the last block of the static system prefix, so the large unchanging part has its own breakpoint (a point up to which the prompt is cached). Then add `cache_control` at the top level of the request, which turns on automatic caching and follows the growing history for you.

```json
{
  "cache_control": {"type": "ephemeral"},
  "system": [
    {"type": "text", "text": "<static agent instructions>", "cache_control": {"type": "ephemeral"}}
  ]
}
```

The top-level half works only on models and platforms that offer automatic caching. Elsewhere that field is rejected, and the conversation tail needs explicit markers too.